After an afternoon of edits he hadn't committed, Callum Gomez wondered whether an agent tidying the repository could wipe them out unseen. Claude Code's auto mode, which routes each tool call through a classifier rather than a permission prompt, includes a check aimed at this. Before a command that could discard uncommitted work, such as

```
git reset --hard
```

the classifier sees the repository's current git status. That lets auto mode know what is being reset. Anthropic listed this among its recent additions to auto mode in its August 7, 2026 announcement.